Dmitri, a freelance bookkeeper helping a print shop plan its promotions, looks at a QuickBooks response and sees an expense total of zero, even though real entries are listed in the rows. He wants to know which part of the response to trust.

The content-strategy skill in Anthropic's Small Business plugin warns about this case. For QuickBooks, it has Claude fetch invoice line items via `profit_loss_quickbooks_account`, with the earlier pre-flight check having set the industry context. Claude is to read either the rows or `monthlyBreakdown`. The skill says never to read the summary fields, because the response's `totalExpenses` reports 0 against real rows. For Dmitri's print shop, that means the figures behind the 30-day content brief come from the detailed entries and not from the zero in the summary.